Ask Claude Tag two unrelated things at a Slack channel's top level, and context from the first ask carries into the second. One session reads the top-level messages and answers the @-mentions posted there. If a request turns out to require tools, investigation, or extended back-and-forth, it gets a dedicated session in a thread beneath the message. The session doing this is the channel's own session, which exists in channels where Claude works outside threads and is distinct from all thread sessions.